**Q: Am I right that the bio-research plugin loads and filters Visium data the same way for DestVI and for resolVI?**

Yes, the opening steps match. In the scvi-tools skill of Anthropic's bio-research plugin, the workflows for DestVI (deconvolution) and resolVI (a spatial model) both read Visium data, calculate quality control metrics, keep spots where `n_genes_by_counts` is greater than 200, and store the counts in a layer named `counts`:

```python
adata = sc.read_visium("spaceranger_output/")

sc.pp.calculate_qc_metrics(adata, inplace=True)
adata = adata[adata.obs['n_genes_by_counts'] > 200].copy()

adata.layers["counts"] = adata.X.copy()
```

Here `sc` is scanpy. This version uses the resolVI variable name, `adata`. The DestVI workflow makes the same calls on an object named `adata_spatial` and also prints the number of spots, the number of genes and the shape of the spatial coordinates.